**Q: I'm building a chat app on the Claude API, and I need to summarize long conversations before they overflow the context. Is there a recommended shape for that summary?**

The Claude Cookbook recipe "Session memory compaction" (published January 16, 2026, written in Python with the Anthropic SDK and `claude-sonnet-4-6`) includes one. Its prompt, `SESSION_MEMORY_PROMPT`, asks Claude to compress the conversation into a structured summary, called session memory, under six headings:

1. User Intent
2. Completed Work
3. Errors & Corrections
4. Active Work
5. Pending Tasks
6. Key References

The prompt tells Claude to optimize this summary for the assistant's ability to keep working, not for human readability. In the recipe's compaction step, the summary replaces the earlier messages so the conversation can continue.